**I assumed Learn with Coursera just runs a single catalog search and hands back results. Is that how it works?**

No, the search is the middle of three steps. The Learn with Coursera plugin from the Claude plugin marketplace begins by diagnosing your needs, using a short set of questions. Second, it searches Coursera's catalog and delivers matching content in real time. The third step is called Path Finder, and it ends with a recommendation for a concrete next step. The order is diagnose, then search and deliver, then Path Finder. Catalog search and content delivery require the Coursera connector to be enabled.